**Can a client reverse a server denial in Claude Managed Agents?**

No. Under the `auto` permission policy the server evaluates each tool call, and a call it has denied stays denied. Sending a `user.tool_confirmation` event with `"result": "allow"` for that call fails with HTTP 400. The rule is broader than denials: the API rejects a confirmation aimed at any event that was not held for approval. Before confirming, read the tool-use event's `evaluated_permission` field and proceed only when it equals `"ask"`.